A freelance translator named Tomás keeps a notebook of questions about AI tools, such as what they know and how far they can be directed. He wants to study these matters one topic at a time, and he likes to try a thing right after learning about it.

The Claude Academy course "AI Capabilities and Limitations" is arranged that way. Its four core topic sections are Next Token Prediction, Knowledge, Working Memory and Steerability, in that order. Each section holds two lessons: one named after the topic and one "Try It Out" lesson.

- "Next Token Prediction", then "Try It Out: Next Token Prediction"
- "Knowledge", then "Try It Out: Knowledge"
- "Working Memory", then "Try It Out: Working Memory"
- "Steerability", then "Try It Out: Steerability"

Tomás can take one pair per sitting and cover all eight of these lessons in four sittings.